**What `assess_risk_level` puts in front of Claude**

The Python function `assess_risk_level(message, unsafe_categories)`, from Anthropic's content moderation examples for the Claude API, builds one prompt out of three parts: the message being judged, the list of unsafe categories, and instructions for scoring risk from 0 (no risk) to 3 (high risk). The prompt closes by requesting a JSON object in this shape, written with doubled braces because it sits inside an f-string:

```python
{{
  "risk_level": <Numerical field denoting the risk level>,
  "categories": [Comma-separated list of violated categories],
  "explanation": <Optional. Only include if risk level is greater than 0>
}}
```

Of the three fields, only `explanation` is optional.